**I assumed revoking a leaked key would drop all its connections. Is that so on self-hosted Claude Managed Agents?**

Not necessarily. An event stream that was opened with a leaked key or a worker token can remain open until the servers are restarted, so revocation alone may leave it connected.

Check your setup before restarting, though: a server running without a database is erased by a restart. On such a server you are weighing that loss against the streams that may still be open.

Single sign-on tokens behave differently. A stream opened with one of those closes one minute after the token expires.